**What order does complete-review.md do things in?**

The `complete-review.md` example command, from the plugin-dev command-development skill for Claude Code, runs in five phases. Phase 1 is automated analysis: inline bash (the !` syntax) runs the plugin's analyzer on the file passed as `$1`. Phase 2 is a deep review that launches the code-quality-reviewer agent. Phase 3 is a standards check with the coding-standards skill. Phase 4 compiles the findings into a report that follows a plugin template, and Phase 5 generates recommendations. The first and fourth phases use these lines:

```markdown
Run plugin analyzer: !`node ${CLAUDE_PLUGIN_ROOT}/scripts/analyze.js $1`

Template: @${CLAUDE_PLUGIN_ROOT}/templates/review-report.md
```

Both paths start with `${CLAUDE_PLUGIN_ROOT}`, the environment variable that gives plugin commands a portable path to the plugin's own files.